**Q: I've built plenty of APIs, and now I'm adding paging to an MCP server. What does the protocol expect from the server side regarding cursors?**

The Model Context Protocol (MCP) gives servers two implementation guidelines, both at the SHOULD level. First, servers SHOULD provide stable cursors. A cursor is the opaque string token, sent as `nextCursor`, that represents a position in the result set. Second, servers SHOULD handle invalid cursors gracefully. For that case, an invalid cursor SHOULD result in an error with code -32602 (Invalid params). Page size is determined by your server, and clients must treat your cursors as opaque, without parsing or modifying them.